"How old is this role, and when did it last change?" Farid, who builds internal dashboards, gets that question from his manager about one access role in the company's Anthropic organization. The `anthropic_rbac_role` data source in the Anthropic Terraform provider (public beta) has a read-only attribute for each half of it. `created_at` indicates when the RBAC (role-based access control) Role was created, and `updated_at` indicates when it was last updated. Both are Strings holding an RFC 3339 datetime, a standard text format for dates and times, so Farid's dashboard should parse them in that format.

```hcl
variable "role_id" {
  type = string
}

data "anthropic_rbac_role" "dashboard" {
  rbac_role_id = var.role_id
}

output "role_created_at" {
  value = data.anthropic_rbac_role.dashboard.created_at
}

output "role_updated_at" {
  value = data.anthropic_rbac_role.dashboard.updated_at
}
```